The docker-memory demo in Anthropic's claude-quickstarts repository builds on the baseline `docker/` self-hosted sandbox demo and differs from it in two ways. First, its container runs the Python SDK's `EnvironmentWorker`, the component that downloads the session's memory store and syncs it. Second, the environment key, the credential used to poll the self-hosted environment, never enters a container.